Webhook Only is the Zoom Marketplace app type limited to event notifications. An app of this kind receives events, makes no API calls and needs no OAuth tokens. According to the App Types reference in the partner-built Zoom plugin for Claude, which is part of Anthropic's knowledge-work-plugins repository, it is best for event logging and for triggering external workflows.